Shipment creation, real-time tracking, manifesting, collections, webhooks and pricing are the topics that one Claude marketplace plugin sets out to cover for The Despatch Company's Voila API. Its listing says it gives Claude "comprehensive knowledge" of Voila's REST API schemas, of shipment workflows and of courier management capabilities. That plugin is listed under the name Voila API.